The page at https://platform.claude.com/docs/en/claude_api_primer carries the title "API primer for Claude ingestion". It is a guide to the Claude API, kept concise and meant to be ingested by Claude, that is, taken in by the model as reading material. A developer who wants Claude to have a short account of the API can supply this primer, which was written for exactly that use.